**Finding out why the prompt cache missed in Claude Code**

A prompt-cache miss in Claude Code can follow from an edited system prompt, from different tool definitions, or from idling beyond the cache's TTL (time to live). The release of September 3, 2026, version 2.1.260, began showing which explanation was probable. That likely cause appeared in two places: the output of the `/cost` command, and the field named `prompt_cache` in the status line.